**How to let Claude analyze a spreadsheet with the code execution tool**

The code execution tool in the Claude API runs Claude's code in a sandboxed container. These steps prepare a spreadsheet analysis.

1. **Confirm the file format.** Uploads may be data files (CSV, Excel in .xlsx or .xls form, JSON, XML), images (JPEG, PNG, GIF, WebP), or text files such as .txt, .md, .py and .js. A sales workbook saved as .xlsx qualifies.

2. **Declare the tool.** Add this object to the request's `tools` array. You write no input schema for it.

```json
{
  "type": "code_execution_20260120",
  "name": "code_execution"
}
```

3. **Match the request to the installed libraries.** For the analysis itself, the container has pandas, numpy, scipy, scikit-learn and statsmodels, with sympy and mpmath for mathematical work. Charts can come from matplotlib or seaborn. For files, openpyxl and xlsxwriter serve workbooks, python-docx and python-pptx serve documents and slides, pypdf and pdfplumber serve PDFs, and pillow serves images. The utilities tqdm, python-dateutil, pytz and sqlite3 are present too.

4. **Plan for follow-up questions.** A container persists for 30 days and can be reused by later requests. Take `container.id` from a response and pass it on subsequent requests, so files from the first analysis remain in place when the user asks for a second chart or a revised summary.